Waiting for a real incident is a poor way to learn whether alerts arrive. A museum's audio-guide team has configured email on its self-hosted Claude Managed Agents server and wants proof today.

The `cma-server check-mail` command sends a test email and reports whether the SMTP server accepted it. The team runs it once per recipient, substituting each address for `user@example.com`.

On Docker Compose:

```bash
docker compose exec cma-server /opt/cma-server/bin/linux_amd64/cma-server check-mail \
  -config /etc/cma-server/config.yaml -to user@example.com
```

An Arm host needs `linux_arm64` in place of `linux_amd64`.

On Kubernetes, the binary sits at a different path:

```bash
kubectl -n cma-server exec deployment/cma-server -- /usr/local/bin/cma-server check-mail \
  -config /etc/cma-server/config.yaml -to user@example.com
```

With three addresses in `mail.recipients`, that means three runs, each changing only the value after `-to`.